Splitting a large diff into chunks meant more passes and lost cross-file dependencies for one customer's review agent, because such diffs exceeded a 200K context window. Once the whole diff could be supplied at once, the customer said, reviews were of higher quality and the harness was simpler and more token-efficient. That account, quoted in Anthropic's 1M context announcement, concerned the Devin Review agent running on Claude Opus 4.6 with 1M context.